# Troubleshooting Guide: Breakout Rooms in the Zoom Windows Meeting SDK

These questions cover breakout room (BO) problems, with answers drawn from the breakout rooms example in the Zoom plugin for Claude.

**What does error code 0 indicate?**
It is `BOControllerError_NULL_POINTER`. The BO controller is null, and the SDK has not been initialized.

**Which code points to missing permission?**
Code 3, `BOControllerError_NO_PRIVILEGE`, means there is no privilege to perform the action.

**What are codes 1 and 2?**
`BOControllerError_WRONG_CURRENT_STATUS` is code 1 and describes an incorrect current status. `BOControllerError_TOKEN_NOT_READY` is code 2 and says the token is not ready.

**How do codes 4 and 5 differ?**
Both concern the BO list upload. With code 4, `BOControllerError_BO_LIST_IS_UPLOADING`, the upload is in progress. With code 5, `BOControllerError_UPLOAD_FAIL`, the upload has failed.

**Why can an attendee not leave a room?**
The host may have disabled the return to the main session. `IsCanReturnMainSession()` on `IBOAttendee`, the regular participant's interface, reveals this, and the example checks it ahead of `LeaveBo()`.

**Is a null list from the Data interface a fault?**
The example does not treat it as one. On `IBOData`, the interface that reads room information, a null from `GetBOMeetingIDList()` is reported as no breakout rooms. A null from `GetUnassignedUserList()`, or a list whose `GetCount()` is 0, is reported as no unassigned users.

**How is the room list callback spelled?**
In `IBODataEvent` it is `OnBOListInfoUpdated()`, with an uppercase first letter. Its companions `onBOInfoUpdated` and `onUnAssignedUserUpdated` start in lowercase.